While refactoring a museum's exhibit-label generator, a developer moves from running agent jobs in-process to starting a container for each. The old loop had no filtering, and she wonders whether everything the queue hands over deserves a container.

Not everything does. In a self-hosted Claude Managed Agents environment, the work poller can yield items that aren't sessions. Her old code passed each item to `handle_item()`, the SDK worker method that services one claimed item, and that method performs the type check automatically. An orchestrator that dispatches containers itself takes over the job and must skip any item where `work.data.type != "session"`. In Python:

```python
async for work in client.beta.environments.work.poller(
    environment_id=environment_id,
    environment_key=environment_key,
    auto_stop=False,
):
    if work.data.type != "session":
        continue
    start_container(work)  # her own launcher
```